**Omitting `expected_content_sha256` (Delete a Memory, Amazon Bedrock)**

`expected_content_sha256` can be left out of a request to Delete a Memory, the beta endpoint of the Claude API on Amazon Bedrock for removing a memory from a memory store. Without this query parameter, the delete is unconditional: the memory is removed whatever its current `content_sha256` hash is. The comparison with the memory's hash, and the HTTP 409 failure on a mismatch, apply only to requests that include the parameter.